# Worked Example: A Power of Attorney Turns Up in the Search

This hypothetical case applies the account-only systems rules of Claude for Financial Advisors, Anthropic's plugin for Claude Cowork. An advisor is reviewing a household whose accounts sit at a custodian, a system that records accounts and owners but no households.

**The search.** A search on the members' names returns three accounts. One member, Dana, owns two of them. On the third, the custodian shows Dana as an agent under a power of attorney. The rules anticipate this: owner records can list people with authority over an account who don't own it, view-only contacts included, and a name search finds them.

**The list.** Because the custodian gives roles, the rules have Claude set the third account apart, with Dana's name and role filled into the form "[name] is [role] on this account, not an owner". It is never to be presented as the household's own. Claude is to ask which accounts belong, which is the household question the skill already asks. If another question is open, both go in one message.

**The confirmation.** Suppose the advisor confirms the two owned accounts. The third is outside the confirmed set, so it stays out of the household's figures and documents. It stays out even of a note saying that it was left out, since it may be another client's.

**The follow-up.** The account still has a tie to the household, so the rules direct Claude to mention it in the reply to the advisor, give Dana's role and ask whether it belongs in this review. It joins the confirmed set if the advisor says it does.